**Q: The wording of claude-for-legal's CODE_OF_CONDUCT.md looks familiar. Am I right that it's based on the Contributor Covenant, and if so, which version?**

You're right, and the version is 2.1. The Code of Conduct in Anthropic's anthropics/claude-for-legal repository on GitHub ends with an Attribution heading, under which it says: "This Code of Conduct is adapted from the Contributor Covenant, version 2.1." The file describes itself as an adaptation, and it sets out its terms under the headings Our commitment, Expected behavior, Unacceptable behavior, Scope, Reporting, Enforcement and Attribution.